On Kwame's mobile team, nobody agrees on a coding assistant. Two developers use Claude Code, one prefers Cursor, another relies on GitHub Copilot, and a contractor works mostly from scripts. Kwame wants one source of context that all of them can reach. Unblocked, a plugin on the Claude marketplace that describes itself as the context layer for agentic software development, works over MCP with five named tools: Claude Code, Cursor, Windsurf, GitHub Copilot and Codex. That covers the three assistants on his team. There are also two other ways in, the Unblocked CLI (a command-line interface) and the Unblocked API, which give the contractor options apart from an MCP connection to a coding assistant.